**My teammate says Claude Code's ultrareview always refuses when a branch shares no history with the base. Mine ran anyway and looked at the whole repo. Was that a bug?**

That's expected behavior, and your teammate's rule is too broad. When `/code-review ultra` or `claude ultrareview` finds no merge-base (a commit shared by your branch and the base branch), Claude Code has a fallback. If it can verify that your clone is complete and the clone has at least one branch, it reviews every tracked file rather than stopping.

The `Could not find merge-base` refusal shows up in two situations: Claude Code can't confirm that the clone is complete, or the repository is one where it can't diff every tracked file.